A ledger of proved, refuted and open statements, kept by a judge sub-agent, tracks progress in one approach to research-level mathematics in Claude Code. Round after round, for hours, that judge poses a few self-contained questions and independent workers tackle them in parallel, with every sub-agent beginning fresh. The session that the user opened only runs these rounds and does none of the mathematics. This design is the multi-agent skill `/math-proof:siege`, part of Anthropic's math-proof plugin.